A bank's detection engineer faces a puzzle: heavy data access by an agent is routine at quarter end but strange at three in the morning on a quiet weekend. A single limit cannot tell those apart. Advanced-tier anomaly detection in Anthropic's Zero Trust for AI agents guide is machine learning-based behavioral analysis with contextual awareness. It deploys ML models trained on normal agent behavior and feeds in context that includes time of day, user activity and business cycles. The aim is to catch subtle anomalies that threshold-based approaches miss. The guide positions Advanced as aspirational for most organizations but as the baseline for high-risk deployments or stringent regulatory requirements.